Claude Haiku 5.5, a smaller and cost-effective model, is an excellent choice for content moderation when costs are a concern. The size of the data matters when selecting a model, and Anthropic's estimate for a social media platform with 1 billion posts per month illustrates why. It puts Claude Haiku 5.5 at $3,610 USD monthly and Claude Opus 5 or Claude Opus 4.8 at $180,500 USD. Actual costs might differ from these estimates.